**Q: 400 when updating Claude Tag settings on a Slack group DM. Why?**

A Slack group direct message takes no Claude Tag settings. The Claude API's beta Update Slack Channel endpoint (`POST /v1/organizations/claude_tag/slack_channels/{id}`) answers HTTP 400 when the target is a group direct message, so that status is the expected result for this kind of conversation.

Rewording the `settings` object won't help, because the restriction comes from the type of conversation and not from a particular value. If you run a script that applies settings across many Slack channels, leave group direct messages out of the list, or handle the 400 response for them and move on to the next channel.